Which lead model gives the lowest bill when Claude Sonnet 5.5 subagents do the reading? On Anthropic's internal defect-search benchmark, the three candidates scored alike, so price decided it: $172 USD per run for Claude Fable 5.1 (mean F1 0.825), $165 USD for pre-release Claude Fable 5.2 (0.833), and $139 USD for the third (0.831). That third setup also undercut its own model running solo on Claude Managed Agents, by 41% against `high` effort for 1.9 fewer points and by 31% against `medium` for roughly equal quality. Its orchestrator was Claude Opus 5.5.